**A walk through INC-2035, a fictional incident thread in the On-Call Kit**

The GitHub repository anthropics/oncall-kit holds Anthropic's On-Call Kit, a reference implementation for putting Claude in a team's incident channel. Among its files is `test-fixtures/corpus/threads/INC-2035.md`, whose title reads "INC-2035 — 2026-07-02 (FICTIONAL — test fixture)". The label applies to everything in the file. The engineer, the date and the technical details are sample data, and no real incident lies behind them.

The invented thread is short and moves through these stages:

1. **Alert.** At 08:10 on the fictional date, a bot called alerts-bot posts that `runner-orphans` is firing and points readers to #ci-alerts.
2. **Acknowledgment.** A made-up responder, Mel Ortiz, replies "on it."
3. **Investigation.** The responder lists `runner.available` by pool, the autoscaler logs, and a command marked as read-only:

```
kubectl get nodes | grep NotReady
```

4. **Comparison.** Node image and driver versions are checked against the last known good state.
5. **Root cause.** The thread gives it as "orphaned agents accumulating."
6. **Fix.** The entry reads "reaped; teardown fix."
7. **Resolution.** A message stamped "+13m" reports that metrics are back to baseline and resolves the incident.

Only two participants appear, the bot and Mel Ortiz. The file carries a "Copyright 2026 Anthropic PBC" header and the Apache-2.0 license identifier, as the repository's README does. The README also states that the kit is not maintained and is not accepting contributions.